Last week Ben had Claude upload hiking photos to his club's shared album app. Tidying up later, he deleted the chat and assumed the uploads went with it. The photos are still in the album.

File transfers with connectors (beta) hand the file to the connected app. From then on, the app handles it under its own terms and privacy policy, or under your organization's agreement with the app. Deleting a chat or session from Claude doesn't delete the file from the connected app, so Ben has to deal with the photos in the album app itself.

For future uploads, he should remember that photos and videos may include other metadata, such as the location where they were taken. The app's terms and privacy policy are the place to learn how it treats what he sends.